Sourcing companies, building market maps, drafting investment memos and monitoring competitors are tasks of private markets research, and one plugin in the Claude marketplace says that it lets Claude carry them out as a research agent. That plugin is CB Insights. Its listing uses the phrase "private markets research agent" for Claude's role and credits CB Insights' predictive intelligence as what powers the work.